# Glossary for the Plugins API: versions and access

The Plugins API serves Claude Enterprise organizations and needs an Enterprise Admin API key. Claude Platform (Claude Console) organizations and organizations with HIPAA readiness enabled cannot use it.

**Archive.** A plugin version's files in the stored `.zip`, returned as `Content-Type: application/zip` by `GET /v1/organizations/plugins/{plugin_id}/versions/{version}/content` (scope `read:plugins`). The content-scan result does not block it, so administrators can open versions that members are not given.

**Installation setting.** A record of who can use an organization-owned plugin, held for the whole organization or for one group. `GET /v1/organizations/plugins/{plugin_id}/installation_settings` (scope `read:plugins`) lists these records by `created_at` descending and accepts a `target_type` filter of `organization` or `rbac_group`. In the Python SDK, a loop over `client.organization.plugins.installation_settings.list(plugin_id)` pulls further pages as needed.

**Inherited default.** The state of a plugin with no organization-wide setting of its own, in which its marketplace's default applies. The list then shows no organization-wide entry, although group entries can still appear.

**`latest`.** A literal accepted in `GET /v1/organizations/plugins/{plugin_id}/versions/{version}`. It stands for whichever version `latest_version_id` names when the request arrives. The archive endpoint does not take it: pass a version ID from the plugin's `served_version_id`, its `latest_version_id`, or the response to `.../versions/latest`.

**Share.** The access record of a member-owned plugin. Such plugins have shares in place of installation settings, and the installation-settings endpoints return `404` for them.

**Target.** The last path segment when addressing one installation setting: the word `organization`, or a group ID that begins with `rbac_group_`. Other values get `400`. `GET /v1/organizations/rbac_groups` (scope `read:rbac_groups`) supplies the IDs, and setting a group that the organization cannot see there gets `404`.